**Anthropic API fundamentals**

Anthropic API fundamentals is the first of five courses in Anthropic's GitHub repository anthropics/courses. It teaches the essentials of working with the Claude SDK. The README names four example topics: getting an API key, working with model parameters, writing multimodal prompts, and streaming responses. That list ends with "etc.", so the four are a sample of what the course covers.